**Should I wait for writes to start failing before I clean up a memory store, or is there a way to get ahead of it?**

Get ahead of it. A Claude Managed Agents memory store (beta) holds at most 10,000 memories, and new ones fail once it's full, so prune stale or redundant entries earlier. The endpoint is `DELETE /v1/memory_stores/{memory_store_id}/memories/{memory_id}`, and the CLI equivalent is `ant beta:memory-stores:memories delete`. In the Python SDK, with `mem` as the memory to drop and `store` as its store:

```python
client.beta.memory_stores.memories.delete(
    mem.id,
    memory_store_id=store.id,
)
```

Deleting a memory leaves its versions in the store's audit history, where past versions might be deleted after 30 days.